Standing in her salon's stockroom, Nadia photographed a long bill for hair color and foils. The items visible in the picture add up to less than the amount printed at the bottom, and she cannot tell which figure is wrong.

The ap-processor skill in Anthropic's Small Business plugin catches this with a footing check: line items plus tax plus freight should equal the total. When they do not, the skill tells Claude to say so and to give both figures. A total that does not foot is also tagged low confidence.

The skill explains that such a mismatch usually means a line was cropped out of a photo, and it calls this "exactly the case where a plausible-looking guess does the most damage." Nadia is therefore shown the sum and the printed total together rather than a guessed line.